**Plugin sharing to groups in Claude**

Plugin sharing to groups lets Claude admins override a plugin's org-wide availability for specific groups. A plugin is a package of skills and connectors, and this control decides which groups see it or auto-install it. An admin can, for example, make a plugin available only to the Legal group. Another option is to auto-install a plugin for Engineering while keeping it hidden from everyone else.